A nursing student named Devon has started talking to his phone instead of typing when he asks Claude to quiz him on anatomy. He wonders whether Claude is prompted with the sound of his voice or with written words, and whether spoken questions need some special phrasing.

The feature Devon is using is dictation on the Claude mobile apps, which lets a user speak a prompt aloud. It works in two steps. First, the spoken words are converted to text. Then that text is used to prompt Claude as if Devon had typed it out himself. When he says, "Give me five questions about the bones of the wrist," Claude is prompted with that sentence in written form. He can word a dictated request the same way he would word one at the keyboard, because the transcribed text serves as the prompt.